The Spacefast plugin for Claude, which publishes websites, dashboards, reports and small web tools, lists several tools that concern domains and DNS. They include `addSpaceCustomDomain`, `checkDomainAvailabilityBatch`, `applyDomainDnsRecordBatch` and `attachDomainDnsProviderZone`. Connecting one's own domain is among the things that the plugin's Claude marketplace listing says a user can do through chat.